**Isn't a "multiplayer agent" just a chatbot with a new name? I've used chatbots for years and don't see what a course could add.**

Claude Academy's "Building Effective Human Agent Teams (Beta)" treats the two as different, and telling them apart is one of the skills it teaches. By the end of the course, learners should be able to distinguish the capabilities of a multiplayer agent from those of a traditional chatbot. The term belongs to the course's idea of multiplayer AI, in which people and agents make up a human-agent team, in contrast to single-player mode, where you ask AI to help with tasks as an assistant. No technical background is needed to follow it.